**Q: Can `EnvironmentWorker.run()` be told to spawn a new container for every session? I can't find the option. This is Claude Managed Agents, self-hosted.**

That isn't what `run()` does. In a self-hosted environment (`config.type: "self_hosted"`, where tool execution happens on your infrastructure), `EnvironmentWorker.run()` polls the work queue and executes the tools in the same process.

Container-per-session isolation means splitting those two jobs. Write a thin orchestrator around the mid-level work poller, which claims items and yields them to your code. For each yielded `work` item, the orchestrator starts a fresh container, and a worker inside that container executes the session's tools. In Python the poller is `client.beta.environments.work.poller(...)`, in TypeScript it is `WorkPoller`, and in Go it is `environments.NewWorkPoller`. Skip items where `work.data.type != "session"` when you dispatch.